A general counsel at a mid-sized manufacturer keeps finding legal software built for law firms, and she wants to know whether anyone designs tools for lawyers who work inside a company. Wordsmith is one such vendor. It builds AI-powered legal technology specifically for in-house legal teams, meaning lawyers employed by the organization they advise, with the aim of helping them service that organization more effectively. Its work covers three areas: contract review, agreement drafting and system integration. Anthropic's customer case study on Wordsmith lists the company's industry as legal, its size as small, its location as Europe, and the product it uses as Claude Code. Those four entries give the general counsel a basic profile of the vendor before she arranges a call.